**Why Claude turned down an "every 15 minutes" schedule**

Asking `@Claude` in Slack to check something every 15 or 30 minutes results in Claude declining the schedule. Once an hour is the highest frequency allowed, so hourly, daily, and weekly timings are the ones to request. This ceiling applies to scheduled jobs, the timed form of standing work that Claude Tag calls routines.